`runner.params.update(...)` changes request parameters in place on the Claude Ruby SDK's tool runner (beta), including the output token limit:

```ruby
runner.params.update(max_tokens: 2048)
```

Adjusting that limit during the loop is something the tool runner allows in general. Other mid-loop changes depend on which SDK you use: appending messages, retrying a turn, and editing a tool result before it is first sent.